The Python SDK worker for self-hosted Claude Managed Agents (beta) has a limit when a session is stopped: it cannot cancel a synchronous custom tool, meaning one defined with `@beta_tool`. The worker gives such calls up to 150 seconds in total to finish. Any tool that is still unfinished afterward is left running, and the worker posts an error result for that tool's call.